**Comic archive: how many panels fit in one call?**

*I remember a flat limit of 100 images on the Claude API. Still true? My files are PNG and GIF.*

Only for models with a 200k-token context window; all other models take up to 600 images per request. On claude.ai the cap is 20 per turn. Supported types are JPEG, PNG, GIF, and WebP, and only the first frame of an animation is used.

Past 20 images, a stricter dimension limit applies to every image in the request. Keeping both dimensions at or below 3,000 px stays under it on all platforms. Size limits also cover each image (10 MB base64-encoded on the Claude API, 5 MB on Amazon Bedrock) and the whole request (128 MB on the first-party Claude API), which you may reach first.